**Who can I share a Claude skill with, and does it just start working for them?**

On Claude Team and Enterprise plans, you have two ways to share a skill, which is a saved process that Claude can repeat. You can share it with specific people, or you can publish it to the organization if your admin allows that. Both options depend on skill sharing being on for your organization. The skill doesn't start working on its own for the people you share it with: each of them turns it on before the first use. What they receive is view-only, so they run the process the way you wrote it.